Before showing an auth button, a Zoom App needs to know whether In-Client OAuth is available, since Zoom Apps SDK APIs vary between running contexts (the surfaces of the Zoom client where an app loads). The Zoom plugin for Claude in anthropics/knowledge-work-plugins handles this in its zoom-apps-sdk skill by fetching the supported API list with `zoomSdk.getSupportedJsApis()` and gating the button on one name. That name is `'authorize'`.

```javascript
const { supportedApis } = await zoomSdk.getSupportedJsApis();

if (supportedApis.includes('authorize')) {
  // In-Client OAuth is available
  showAuthButton();
}
```